`simpleIconToPng` turns a `simple-icons` brand icon into a PNG file in S&P Global's funding-digest skill, from the anthropics/financial-services repository. It applies the brand's official color by replacing `<svg` with `<svg fill="#${icon.hex}"`, then has `sharp` resize the image to 128×128 with `fit: 'contain'` on a transparent background (alpha 0) and write the PNG.

```javascript
const sharp = require('sharp');

async function simpleIconToPng(icon, outputPath) {
    const coloredSvg = icon.svg.replace('<svg', `<svg fill="#${icon.hex}"`);
    await sharp(Buffer.from(coloredSvg))
        .resize(128, 128, { fit: 'contain', background: { r: 255, g: 255, b: 255, alpha: 0 } })
        .png()
        .toFile(outputPath);
}
```